Once an AWS KMS key exists, Claude Platform on AWS has to be told about it for CMEK (customer-managed encryption keys). That takes a **Display name** and the key itself, either picked in **KMS key ARN** or pasted after clicking **Enter ARN manually**, followed by **Add**. The form opens from the **Add key** button on the Data retention page of the Claude Console. Look for the button under **Encryption keys**, and set the top dropdown to **Organization** should that section be missing.